Bash commands, file edits, user prompts and session stops are the four kinds of event across which a guardrail for Claude can match a regular expression (regex) pattern. That support comes from Hookify, a plugin in the Claude marketplace. Its configuration format is a markdown file with YAML frontmatter, so setting up a rule does not require the user to write code.